`stop_reason: budget_reached` is the dependable sign that a Claude Managed Agents session has reached its session budget, and the 400 returned for a `user.message` serves the same purpose. Comparing the reported `list_cost` with the cap is unreliable. That figure is rounded to the nearest cent and can differ from the exact amount by up to half a cent in either direction, while enforcement uses exact amounts. A session showing a `list_cost` equal to its cap may not be paused yet.